**`byop.enabled` and `byop.pin`**

`byop.enabled` and `byop.pin` are the two Zoom Cobrowse SDK config options that deal with custom PINs. `byop.enabled` is a boolean that turns on the use of custom PINs, and `byop.pin` is a string that holds the custom PIN value. They appear in the config options table of the Cobrowse SDK API reference in the partner-built Zoom plugin (Anthropic's `knowledge-work-plugins` repository) and are part of the `config` object used at initialization:

```javascript
const cobrowse = new ZoomCobrowse(config);
```